# Troubleshooting uploads from a Code session to the built-in browser

**Applies to:** Claude Desktop on third-party (3P), version 19.39161.0 or later, where Claude can upload device files to pages in the app's built-in browser during a local Code session.

**Symptom: Claude uploaded a project file and nobody was asked.**
Look at the session's permission mode. In **Auto mode** and in bypass permissions mode, this is expected for most files that come from the session's folders. If the page was on `localhost`, it is expected for most such files in any mode.

**Symptom: an approval question appears even in Auto mode or bypass permissions mode.**
Check where the file is stored. In these modes a file outside the session's folders requires the user's approval, except when the safety classifier reviewed the upload and allowed it.

**Symptom: the file is refused, and switching permission modes makes no difference.**
Ask the administrator whether `allowedWorkspaceFolders` is set. With that key in place, Claude Desktop turns down a file located outside both the listed folders and the session's own folder, and it does so in every permission mode.

**Symptom: site restrictions are configured, but an upload to a `localhost` page still worked.**
Restricting which sites Claude can open is the way to control upload destinations, but `localhost` is outside its reach. The site lists don't limit uploads there. `allowedWorkspaceFolders` remains available for narrowing which files are eligible.

**Symptom: uploads aren't available at all.**
Confirm the app version and that the Code session is local. Users in organizations on the Enterprise Admin Console might not have the feature.